At a freight-auction marketplace, everyone has switched to the new connectors and the old ones are removed. The on-call engineer now needs the old pods that linked Claude to the bid history to shut down before removal.

For a replaced Claude Enterprise MCP tunnel marked "This is a beta tunnel", scale the old install to zero and wait for its gateway pods to be deleted. On Argo CD, turn off automated sync first. With the default name `mcp-tunnel`:

```bash
kubectl -n mcp-tunnel scale deployment/mcp-tunnel --replicas=0
kubectl -n mcp-tunnel wait --for=delete pod --timeout=330s \
  -l app.kubernetes.io/instance=mcp-tunnel,app.kubernetes.io/component=gateway
```

Should the 330-second wait time out, look for a stuck pod before running the commands again:

```bash
kubectl -n mcp-tunnel get pods
```

Repeat this for each old install under its own name. Never use `mcp-tunnel-3`, which would act on the new install.